**I'm about to write my first CLAUDE.md for Claude Code. It has to follow a fixed schema to be read properly, doesn't it?**

No, CLAUDE.md has no required format. Anthropic's guide to the file recommends keeping it concise and human-readable, and treating it like documentation that both humans and Claude need to understand quickly. As for content, the guide lists what this project-context file can document: common bash commands, core utilities, code style guidelines, testing instructions, repository conventions, developer environment setup and project-specific warnings. How you arrange that material is up to you.